**Generic Plugins and Company-Specific Plugins**

Anthropic's GitHub repository anthropics/knowledge-work-plugins holds 11 open-source plugins built for Claude Cowork and also compatible with Claude Code. A plugin bundles the skills, connectors, slash commands and sub-agents for one job function, such as sales, legal or finance. Skills are files of domain expertise and step-by-step workflows that Claude draws on automatically when they are relevant. Connectors link Claude to external tools through MCP servers.

The repository's README does not present the plugins as finished products. It calls them "generic starting points" and says they become much more useful once a company customizes them for how it actually works. Under the heading "Making Them Yours", it names four ways to do this:

1. **Swap connectors**, so that the plugin reaches the tools the company uses.
2. **Add company context**, so that Claude understands the organization.
3. **Adjust workflows**, so that instructions match the team's real practice.
4. **Build new plugins** for roles and workflows that are not yet covered.

The first three change a plugin that already exists, and the fourth adds to the collection. All of them involve editing or writing files, because every plugin component is markdown or JSON, with no code, infrastructure or build steps.

Anthropic also makes a claim about what happens at the scale of a team. According to the README, as a team builds and shares plugins, Claude becomes a cross-functional expert. The context that the team defines gets baked into every relevant interaction, and the README says this lets leaders and admins spend less time enforcing processes and more time improving them.